**Q: How do I pick a Bedrock service tier in Claude Code?**

Set the `ANTHROPIC_BEDROCK_SERVICE_TIER` environment variable, which Claude Code added in version 2.1.122. It selects the service tier used with Amazon Bedrock and accepts one of three values: `default`, `flex` or `priority`. Claude Code sends the chosen tier as the `X-Amzn-Bedrock-Service-Tier` header. For example, this selects the `flex` tier before starting a session:

```bash
export ANTHROPIC_BEDROCK_SERVICE_TIER=flex
claude
```

Replace `flex` with `priority` or `default` to select one of the other two tiers.